# Briefing for a security lead: is the Compliance API available to us?

**What it is.** When a team needs Claude usage records in code for audit, governance, or compliance purposes, the Compliance API is the Anthropic feature to use. Its subject matter is activity, chats, files, projects, sessions in Claude apps, and users.

**Who uses it, and for what.** Security, legal, and compliance teams audit activity with it, send events on to their other tools, and retrieve or delete content. The endpoints that serve content are restricted to Claude Enterprise data.

**What each customer type gets.**

- *Claude Console customers* can read the Activity Feed, the record of events in the organization.
- *Claude Enterprise customers* can read the Activity Feed too. They are also covered for the directory of users, roles, and groups across linked organizations, each organization's effective settings, claude.ai chats, files, and projects, and sessions in apps including Cowork, Claude Code, and Claude Tag.

**If we run on a cloud platform.** Organizations on Claude Platform on AWS do not create a Compliance Access Key or an Admin API key. They read the Activity Feed and call the Safety Cases API using that platform's base URL and credentials. Organizations on Claude Models on Google Cloud (Anthropic managed) skip key creation as well and authenticate with platform credentials, with one difference in addressing: the base URL is used without the workspace.

**What to confirm before assigning the work.** Access is not uniform across callers, since the type of credential and the scopes attached to it determine what a request reaches. Ask the implementing engineer to state which kind of organization you have, which credential they will use, and which data they need to read.